Claude Managed Agents, Anthropic's suite of APIs for building and deploying cloud-hosted agents, let Rakuten deploy each specialist agent within a week, according to Yusuke Kaji, General Manager of AI for Business at Rakuten. He said the agents managed long-running tasks across engineering, product, sales, marketing and finance. Working in sandboxed environments, they generated apps, proposal decks and spreadsheets.